**Cache writes: counted against the Claude API ramp limit or not?**

Counted. A ramp limit caps how fast your organization's token usage on a model can grow, and it treats prompt caching the same way the cache-aware input tokens per minute (ITPM) limit does:

- Uncached input tokens (`input_tokens`, the tokens after the last cache breakpoint) count.
- Tokens written to the cache (`cache_creation_input_tokens`) count.
- Tokens read from the cache (`cache_read_input_tokens`) don't count.

Take a large document as an example. The request that first writes it to the cache adds those tokens to the usage measured against your ramp limit. Later requests that read the same document from the cache add nothing for those tokens, only for their uncached input and any new cache writes.